**Q: We've got HIPAA readiness sorted for Claude in Microsoft Foundry. Our engineers run Claude Code through the same Foundry setup, and one wants to paste in real patient records to debug a parser. That's covered now, isn't it?**

It isn't. HIPAA readiness doesn't extend to Claude Code used through Microsoft Foundry, so protected health information (PHI) has to stay out of those sessions. Having your Business Associate Agreements and the HIPAA configuration on the Azure subscription doesn't change that.

Claude Code isn't the only exclusion. Before sending PHI in any Foundry call, check Anthropic's list of what HIPAA readiness does not cover. The HIPAA Implementation Guide at https://trust.anthropic.com/resources lists the requirements and covered features.